Three months into using Claude Enterprise, a construction firm reorganizes. Sam, the administrator, has two changes queued: rename a group, and point the "Site Leads" list in the company directory at a different role. He plans to try both on Monday morning and undo whatever goes wrong.

The two changes carry different risk. The group structure in Claude Enterprise is low stakes to change: an administrator can add a group, rename one, or change the role attached to it. The mapping needs care. It is the rule that membership in an identity provider (IdP) group grants a role in Claude. Once a mapping is live, changing it changes access for every member it covers, and reversing it means a second mass change rather than a simple undo. Sam can rename the group freely, but he should confirm who the Site Leads mapping covers before changing it.